**Before and after: five changes Thomson Reuters reported in July 2026**

Anthropic's July 8, 2026 article on Thomson Reuters describes several kinds of work that changed as the company built on Claude. Quotations and time figures come from Thomson Reuters CTO Joel Hron.

| Area | Before | After |
|---|---|---|
| Legal research | It "would take dozens of hours." | It arrives "in a matter of minutes," as a starting point that professionals evaluate and refine. |
| Company tools | They were offered as standalone software. | One agent can access hundreds of them simultaneously. |
| CoCounsel Legal, the company's legal AI platform | It ran separate skills one after another. | Rebuilt on the Claude Agent SDK, it plans, delegates and orchestrates across tools and content sources in real time. |
| A production issue | Root cause analysis took three hours. | An internal error-remediation tool built on Claude made it a four-minute fix. |
| Motion drafting | The task "always required far too much context and precision" for earlier models. | The article says Claude Fable 5 brought it within reach. |

The research agents are tuned for "not just search and not just retrieval, but citation validation and verification," which lets professionals review, verify and apply their judgment. With so many tools behind one agent, Hron said the company's big test for Claude is how well it makes plans and uses those tools effectively and correctly.

For CoCounsel Legal users, the rebuild means defining an outcome instead of dictating each step. The article states that customer data remains protected and is not used to train third-party models.

Drafting was still in development as of the article's date. Thomson Reuters was building advanced drafting capabilities for complex legal work, including filings that Hron said professionals would otherwise "spend days or weeks perfecting."